**Bringing a fork's upstream into a running Claude Code cloud session**

Someone working on a fork in a Claude Code cloud session may need the upstream repository too, and it sits under another GitHub owner. From release 2.1.282 (September 24, 2026), that upstream could be added while the session was running and already held a repository, and this also worked when the session began in Slack. The release described it as attaching a repository from a different GitHub owner.